**Q: Exact names of the Sisense MCP widget/chart tools?**

The Sisense MCP connector for Claude lists nine tools for widgets and charts:

- `createWidget`
- `updateWidgetTitle`
- `updateChartType`
- `rebindWidgetQuery`
- `updateWidgetSorting`
- `updateChartTrendForecast`
- `updateWidgetStyle`
- `updateWidgetDataOptions`
- `updateChartMeasureTypes`

Although the names begin with words such as "create" and "update", the connector never creates, edits or deletes widgets in Sisense itself. Charts are rendered as live Sisense visualizations in the Claude conversation, where a user can refine them turn by turn.